# Post-incident review: gaps in an Activity Feed import (Compliance API)

This hypothetical review covers an import job that copied Compliance API Activity Feed history into a database and ended up with missing rows. Four causes were found.

**The cursor was saved too early.** The job wrote `last_id`, the opaque cursor each page returns, before storing the page, so a crash skipped data. The rewritten backfill saves the cursor last:

```text
cursor = stored_cursor
loop:
  if cursor is not null:
    page = GET /v1/compliance/activities?after_id={cursor}&limit=100
  else:
    page = GET /v1/compliance/activities?limit=100
  store(page.data)
  if page.last_id is not null:
    cursor = page.last_id
  if not page.has_more: break
persist(cursor)
```

A null cursor drops `after_id` from the request, a null `last_id` leaves the cursor untouched, and `has_more` being false ends the loop.

**The organization column rejected nulls.** `organization_id` names the organization where an activity occurred, but it is `null` for events tied to no organization, such as activities belonging to an account. On a copied activity it names the organization that received the copy. `organization_uuid` follows identical scoping in UUID form, so both columns now accept null.

**An unknown type raised an exception.** The handler now passes through unrecognized `type` and `actor.type` values and ignores unexpected fields, which keeps it working when new activity types ship.

**Session deletions arrived behind the job.** A `ccr_session_deleted` activity, which records deletion of a session in the cloud, can show up hours or days after the Compliance API or the retention policy deletes the session's chat, and its `created_at` is the deletion time. The job now re-queries older windows and deduplicates on `id`. Sessions removed because a user deleted a scheduled task never get this activity.